The Admin API endpoint `GET /v1/organizations/academy/enrollments` lets an organization's own software read Claude Academy enrollment records. These are nearly the same records that people with analytics access can already see and download on the Org reports page in Claude Academy. Anthropic describes the match as "nearly the same" rather than identical. The endpoint is for eligible Claude Enterprise organizations.